A recruiting app extracts details from résumés, and many of them list no phone number. The developer copied `nullable` from the company's OpenAPI file, which the Claude API rejected with a 400 error.

Claude structured outputs allow an empty value through a type list that includes `null`:

```json
{ "type": ["string", "null"] }
```

Fields that use `enum`, `const` or `allOf` need a different form. The existing schema becomes one branch of an `anyOf`, and `{"type": "null"}` becomes the other. A seniority field would look like this:

```json
{
  "anyOf": [
    { "type": "string", "enum": ["junior", "senior"] },
    { "type": "null" }
  ]
}
```

No `type` sits beside the `anyOf`, since that combination returns a 400 error. On Claude 5.5 and earlier models, properties that allow `null` count toward the limit on union types.